`ProcessEnvironmentWork`, `DeleteEnvironment`, `ArchiveEnvironment`, `UpdateEnvironment` and `CreateEnvironment` together cover every write route under `/v1/environments` on Claude Platform on AWS. Closing all of those routes requires an AWS IAM deny on all five:

```text
aws-external-anthropic:ProcessEnvironmentWork
aws-external-anthropic:DeleteEnvironment
aws-external-anthropic:ArchiveEnvironment
aws-external-anthropic:UpdateEnvironment
aws-external-anthropic:CreateEnvironment
```

Archiving needs attention of its own, because denying the wildcard `aws-external-anthropic:Delete*` does not block `ArchiveEnvironment`.